**When the report says the tests pass**

A statement that all tests pass, written at the end of a Claude Code run that nobody watched, is only a claim. You did not see the tests execute, yet whether they ran and passed is what decides if the work can be accepted. Take the choice out of Claude's hands by making the test run automatic and impossible to skip. In Claude Code the mechanism for this is a hook with your tests wired into it.